Disabling a customer-managed key (CMEK) on Claude Platform ends Anthropic's ability to decrypt the data under that key within about an hour. The CMEK is the key that your organization holds in its own key management service and that Anthropic uses to encrypt your data. Neither revoking nor disabling it deletes anything, and reads that happened earlier are not undone. The key's coverage also has an exception, because a small set of records stays outside it entirely.